The Compliance API in Claude Enterprise does two jobs. It lets an organization export its conversations, which are retained according to the organization's own policy. It also provides activity logging for security monitoring, a purpose it serves alongside Audit Logs. Configuring access to both the Compliance API and Audit Logs is part of the pre-launch checklist for a Claude Enterprise deployment.